**Swapped the model name, and cost per ticket went up**

*We moved our helpdesk bot from Claude Opus 4.8 to Claude Opus 5 and kept the prompt as is. Quality looks flat, spend doesn't. Did I break something?*

Check the unchanged prompt first. Anthropic saw the same result in a support-desk evaluation: prompts written for Claude Opus 4.8 cost more per ticket on Claude Opus 5, with no change in accuracy. An upgrade without a prompt audit can raise spend.

In that evaluation, auditing the same prompts made Claude Opus 5 cheaper than the unaudited version and more accurate. Running `/claude-api prompt-audit` in Claude Code reports text written for a different model and proposes fixes as a diff.